A real-estate analytics firm needs to review thousands of separate lease documents and produce one portfolio report. The material is far more than one context window holds, and the firm's script currently feeds it through a single agent in sequence.

The orchestrator strategy on Claude Platform is designed for work like this. A frontier model runs the loop: it plans the job, dispatches pieces to other models that do the bulk work, and synthesizes what comes back. It fits work that fans out across genuinely independent files, documents or cases, especially more than one context window of it. Leases that can each be read without the others qualify.

The frontier model's cost scales with how hard the pieces are to coordinate. To build it, the firm uses multiagent orchestration in Claude Managed Agents, configuring an orchestrator agent and the subagents it can call, each with its own model.